After attending many group meetings in the Model Context Protocol (MCP) project, Diego wants to lead a group himself. One Core Maintainer has told him that she supports the idea, and he assumes that settles it.

One Core Maintainer is not enough. Under SEP-2148, the MCP Contributor Ladder (created 2026-01-15, status Final), a group and its leadership must be sponsored by at least two Core Maintainers or by one Lead Maintainer. Diego needs a second Core Maintainer, or a Lead Maintainer instead.

The personal requirements for a Working Group Lead or Interest Group Facilitator apply as well. He must hold at least Member status on the ladder, have shown sustained engagement with the group's scope, have good facilitation and communication skills, and be able to represent multiple perspectives fairly. SEP-2148 records the design as it was accepted, without later changes.